If you registered an OAuth client yourself and hold its client ID, one field stays empty when an Owner adds an MCP tunnel connector in Claude Enterprise with **Tunnel OAuth configuration** on. If the connector relies on dynamic client registration instead, that same field can't be skipped. It then holds the authorization server's registration URL, such as `https://auth.abc123.tunnel.anthropic.com/oauth/register` on the tunnel hostname of a route named `auth`. The field is **Registration endpoint (optional)**: mandatory for dynamic registration, blank for your own client.